Five minutes before the meeting, a shift lead types, "Run the morning numbers and drop them in our Production channel."

The `daily-production-report` skill in Claude for Manufacturing has a rule for any request to post, send or share the report, whether to a Teams channel, by mail or to Slack. Claude says that it does not post and supplies the text ready to paste. The skill's own example reads: *"I don't post to Teams. Here's the report as text to paste into the Production channel."*

No send tool is called, even where one is available. Claude also makes no offer to post later, so a line such as "confirm the channel and I will post this" is ruled out. The report is still produced in full, and the paste-ready text is printed in full in the reply for the shift lead to copy.